**Q: Does Campfire use Claude internally too, or only in the product it sells?**

A: It uses Claude in both places. According to Anthropic's case study, 100% of Campfire's engineering team uses Claude to accelerate feature development and deployment. The figure applies to the engineering team, and the case study presents it as an internal extension of the efficiency that Campfire's customers have seen. On the product side, Campfire, which makes accounting software for high-growth tech companies, integrated Claude to power its Ember AI chat interface, automated bank reconciliation, and intelligent data integration.